**Q: I've just joined an IT support team and I'm not much of a scripter. Can I just ask Claude in plain words to look up an asset or hand a ticket to someone in Freshservice?**

That is how the Freshservice plugin's Claude marketplace listing describes it. The listing says you can fetch asset details, check ticket statuses, assign agents and automate routine IT workflows using natural language. Your two examples, looking up an asset and handing over a ticket, match the first and third items on that list. The listing presents the plugin as "an intelligent IT service management agent that helps your team resolve issues faster and keep operations running smoothly." That wording about faster resolution is the listing's own claim about the plugin.